# Postmortem: a Mac worker that never started

**Setup.** A team tested Claude Managed Agents (beta, Claude API) with a `self_hosted` environment and a Mac running the `ant` CLI worker.

**Symptom.** A new session did nothing and reported no failure.

**Background.** A self-hosted environment is a work queue. Creating a session enqueues a work item; a worker must claim it, download the agent's skills and the session's memory stores (copies of what Anthropic stores), and then run each tool call that Claude requests from Anthropic's side, posting results back. With no worker connected, a session stays queued.

**Diagnosis.** From a laptop, with the Claude API key rather than the environment key in `ANTHROPIC_API_KEY`, an engineer ran this Python SDK check:

```python
import anthropic

client = anthropic.Anthropic()
environment_id = "env_..."

stats = client.beta.environments.work.stats(environment_id)
print(f"workers_polling={stats.workers_polling}")
```

It printed 0, and a connected worker gives at least 1.

**Cause.** The startup script, written for Linux, tried to create `/workspace` and exited before launching the worker. The macOS root volume is read-only, so `mkdir` can't make that directory.

**Fix.**

```bash
mkdir -p ~/workspace
ant beta:worker poll --workdir ~/workspace
```

Because the agent uses skills, the team also added the full path printed by `echo ~/workspace` to its system prompt.

**Host notes recorded for next time.**

- Worker hosts are Linux or macOS with Bash at exactly `/bin/bash`.
- On macOS, the worker's bash tool runs system Bash 3.2. A newer Homebrew Bash doesn't replace it.
- Only outbound HTTPS is required.
- Memory stores on macOS need the host to be prepared first.